While debugging a fitness-coaching app, a developer prints the object returned after starting a session with an opening message. The message appears nowhere in it, and the developer suspects it was dropped.

Nothing was lost. In Claude Managed Agents, events supplied through `initial_events` at session creation are persisted and given server-assigned IDs before the call returns, but the create response does not repeat them. Seeing them, or collecting their IDs, takes a separate read of the session's events with `sessions.events.list(session.id)`. The Python SDK version looks like this:

```python
session = client.beta.sessions.create(
    agent=AGENT_ID,
    environment_id=ENVIRONMENT_ID,
    initial_events=[
        {"type": "user.message", "content": [{"type": "text", "text": "Plan a 5K training week."}]},
    ],
)
events = client.beta.sessions.events.list(session.id)
```

An app with no use for those IDs can skip the second call.